To make a Claude API SDK give up after its first failed attempt, set the client's retry count to `0`. Without that change, the SDK sends the original request and then up to two retries, three attempts in total. Any other retry count is set the same way, on the client. The setting is called `max_retries`, with these language-specific forms:

| SDK | Setting |
| --- | --- |
| TypeScript, PHP | `maxRetries` |
| Java | `.maxRetries()` |
| C# | `MaxRetries` |
| Go | `option.WithMaxRetries()` |
| Rust | `.max_retries()` |